AWS Marketplace is one of the channels through which Voyage AI's text embeddings can be obtained, according to the Claude Cookbooks embeddings guide (`third_party/VoyageAI/how_to_create_embeddings.md` in the anthropics/claude-cookbooks repository). A text embedding is a vector of floating point numbers that represents a string. The guide breaks AWS access into two steps. First the user subscribes to the model package, and after that the user deploys the model package.